A payments developer has a tool argument for how the customer pays, and she wants the gateway to see it under the label "Method". A colleague objects that this would overwrite the header that names the protocol operation.

No clash occurs. SEP-2243, the Model Context Protocol (MCP) proposal for Streamable HTTP headers (created 2026-02-04, Final), defines `Mcp-Method` as a standard header mirroring the body's `method` field. Separately, the `x-mcp-header` annotation on a tool parameter produces a custom header in the form `Mcp-Param-{Name}`. A name that matches a standard header is allowed:

```
"x-mcp-header": "Method"
```

This produces `Mcp-Param-Method`, not `Mcp-Method`. She can keep the label, and the gateway rule for payment type should read `Mcp-Param-Method`. SEP-2243 reflects the protocol design at acceptance, while the current MCP specification is the authoritative reference.